A data analyst at a regional tourism office has built a question-answering notebook over several city articles. Each query returns a Python object, and she wants only the answer text, shown large enough to read on a meeting-room screen.

The Claude Cookbook tutorial "Multi-document agents", published March 2, 2024, handles this step. It is written in Python with LlamaIndex and Claude Opus 5.5 and builds one ReAct agent (an agent that alternates reasoning with tool calls) per city document. The object returned by `query_engine.query(...)` holds the final answer text in its `.response` attribute. The notebook wraps that text in an HTML paragraph with a 20-pixel font:

```python
from IPython.display import HTML, display

response = query_engine.query("Who and when was Houston founded?")
display(HTML(f'<p style="font-size:20px">{response.response}</p>'))
```

Here `query_engine` is the LlamaIndex query engine that the tutorial uses to pass each question to a city's agent. Both `HTML` and `display` come from `IPython.display`.